The sandbox for `code_execution`, the Claude API tool that lets Claude run code on Anthropic's infrastructure, is an isolated container with a fixed specification:

- Language: Python 3.11
- Compute: 1 CPU
- Memory: 5 GiB of RAM
- Storage: 5 GiB of disk
- Network: no internet access

Everything that Claude runs with this tool happens inside those limits. The container is fully sandboxed, so a script running there cannot reach a website or any other internet service.